# Worked example: reviewing an iOS webview plan against the Zoom plugin's lifecycle

Suppose a developer drafts a plan for an iOS screen that opens a campaign URL in a WKWebView, the app's webview. A reviewer checks it against the iOS WKWebView lifecycle in the virtual-agent skill of the Zoom plugin for Claude.

**The draft plan**

1. Create a `WKWebViewConfiguration`.
2. Present the webview controller with the campaign URL.
3. Register message handlers.
4. Handle callbacks and external links together in `userContentController:didReceiveScriptMessage:`.

**What the review finds**

*The setup is incomplete.* The skill's lifecycle opens by creating a `WKUserContentController` along with the `WKWebViewConfiguration`. It then adds user scripts for context injection and bridge handlers. The draft has neither the controller nor the scripts.

*Two steps are reversed.* In the skill, message handlers are registered before navigation, and the webview controller is pushed or presented with the campaign URL only afterward. The draft presents first.

*External links are in the wrong place.* Processing callbacks in `userContentController:didReceiveScriptMessage:` matches the skill. Navigation and external links, however, are routed in the WKNavigation delegate callbacks.

*Teardown is missing.* The lifecycle ends by removing the message handlers during teardown, and the draft never removes them.

**The corrected plan**

1. Create `WKWebViewConfiguration` and `WKUserContentController`.
2. Add the user scripts for context injection and bridge handlers.
3. Register the message handlers ahead of any navigation.
4. Push or present the webview controller with the campaign URL.
5. Process callbacks in `userContentController:didReceiveScriptMessage:`.
6. Route navigation and external links in the WKNavigation delegate callbacks.
7. Remove the message handlers at teardown.